# From generated code to hand-off: the last step of `/scaffold-commerce-agent`

In the commerce-builder plugin (anthropics/commerce-agents), `/scaffold-commerce-agent` ends with a verify and hand-off step. By then the backend's unfinished methods are stubs, each marked with a TODO. An exception they raise reaches the model as the tool executor's `unavailable_text`, unless `domain_error` on `BaseToolExecutor` (`commerce-common/commerce_common/execution.py`) maps it.

**First**, the project's linter runs on the generated code, along with its type checker when there is one.

**Second**, the agent is constructed with the stub backend and a fake client from `commerce_common.testing`:

```python
FakeClient([text_message("hello")])
```

One message is sent, and the check asserts that a `text_delta` event returns. For a service, the message goes through the chat route and the session is loaded again; finding the turn in the transcript proves the session store.

**Third**, when credentials are available, one turn runs on the real client and the reply is shown.

**Fourth**, the shell, meaning the service or other wrapper around the agent, is grepped. After session start, requests must carry only the session id, and no request field or tool argument may name a user, merchant, or operator. This is rule 10 of the commerce-trust-safety skill. A project with both a shopping and a merchant agent repeats these four checks for each.

**Last**, the command prints what to do next:

- commit the scaffold with the decision record, the plan written into `CLAUDE.md`;
- confirm that `requirements.txt` pins the packages at the recorded ref or vendors them;
- wire the stubs, session store, and checkout handoff left as TODOs;
- run `/add-commerce-flow` with `search-discovery` or `performance-insights`, then `/author-commerce-evals` once a flow works;
- read `docs/deployment.md` and `docs/safety.md` before exposing the agent.